The detailed process for querying an investigation log, along with the citation rules and the templates for flagging gaps, is kept in a reference skill called `internal-investigation` within Anthropic's claude-for-legal `employment-legal` plugin. Claude is told to load that reference skill before any substantive work and to run its Mode 3, labeled Query. This direction is step one of the plugin's `investigation-query` skill, which answers an attorney's questions against an open log.